From gathering to deciding: that is how Anthropic describes the change in the work of its product managers. The gathering in question covers usage numbers and relevant customer feedback, which Claude now collects before drafting a product requirements document against the team's structure, leaving the decisions to the product manager. Anthropic attributes the shift to stacked plugins in Claude Cowork, where its product team combines the productivity, data, sales and product plugins instead of relying on a single plugin for product management.